An engineer at a property-management company tried Claude through an official OpenAI SDK to answer tenant questions, and it worked. The next release needs to read lease PDFs and point to the passages behind each answer, and she wonders whether to keep the current client.

Her prototype uses the OpenAI SDK compatibility layer, which lets OpenAI SDK code call Claude. The feature has stable status on the Claude API and is intended to stay fully functional with no breaking changes. Anthropic's priority, however, is the reliability and effectiveness of the native Claude API.

The native Claude API gives the best experience and access to the full feature set: PDF processing, citations, thinking and prompt caching. Since the lease assistant needs PDF processing and citations, she should build that release on the native Claude API.